# Design note: lasting rules in CLAUDE.md, per-run instructions in `append`

**Context.** Our coding agent runs on the Claude Agent SDK for Python inside one repository. It needs standing rules about the codebase and a short instruction that differs on each run.

**Decision.** Standing rules go in the project's CLAUDE.md. Per-run text goes in `append` on the `claude_code` preset, the system prompt used by the Claude Code CLI.

**Why CLAUDE.md for standing rules.** It is a per-project file that we manage on the filesystem, so it is versioned with the repository and applies to this project specifically. Sessions in the project can reuse it, provided `setting_sources` loads the project source. It only adds instructions, and the preset's tool guidance and built-in safety are untouched. The system prompt itself is not modified by it: the SDK delivers the file's content inside the conversation, as project context.

**Why `append` for per-run text.** The SDK's approaches are built to compose. CLAUDE.md, or equally a persistent output style, establishes long-lived behavior, and `append` layers session-specific instructions over it without altering anything saved.

```python
import asyncio
from claude_agent_sdk import query, ClaudeAgentOptions


async def main():
    async for message in query(
        prompt="Review the staged changes",
        options=ClaudeAgentOptions(
            system_prompt={
                "type": "preset",
                "preset": "claude_code",
                "append": "For this run, focus on error handling.",
            }
        ),
    ):
        print(message)


asyncio.run(main())
```

**Consequences.** A rule change is a commit to CLAUDE.md. A change of focus is an edit to the calling code and lasts for that session only. If another program needs the same `append` text, it has to duplicate it, and text that keeps being copied is a candidate for the file.